**Q: Our React app needs to show Knock guides. Am I right that knock-in-app-ui is the skill in the Knock plugin for Claude that helps with this, including when they don't render properly?**

Yes, that is the one. The knock-in-app-ui skill in the Knock plugin gives guidance for implementing Knock in-app UI in a web app. Its focus is Knock guides in React, and it covers three stages of the work: setting the guides up, rendering them and debugging them. A guide that fails to render in your React app falls within that focus.